**Looking up one day's artifact creation by format**

To see artifact-creation activity for a particular day, split according to MIME type (the identifier for a content format), an organization can use the analytics endpoints of the Claude API. A `GET` request to the path below retrieves that daily breakdown.

```
GET /v1/organizations/analytics/artifacts
```

This operation is named Get Artifact Activity, and its path sits under `/v1/organizations/analytics`.